Hoping to keep production on stable behavior, the lead of a genealogy site's letter-transcription feature searches the Claude Platform on AWS permission list for something to deny that would cover only pre-release calls. The search turns up nothing.

No such IAM action exists. Beta variants of a route, meaning requests that carry the `anthropic-beta` header, do not have a separate action. The action mapped to a route also authorizes requests to that route with the header. A role allowed `aws-external-anthropic:CreateInference` can call `POST /v1/messages` with or without `anthropic-beta`, and `CreateBatchInference` covers `POST /v1/messages/batches` the same way.

For the lead, this means the choice of action names cannot tell beta and non-beta calls apart. Keeping the header out of production requests is a job for the application's own code. Conversely, trying a beta needs no new action in the policy.